A user deciding how to speed up a Claude API workload receives two options, one that costs no more than today and one that stays within the agreed cost limit per task. Each change kept in them has been taken out once to reveal its share, and both options have been run again in a fresh pass, which supplies the reported figures. The user then makes the call. These are stages five through seven of the measured search.